**Review comments on a model-selection proposal for a coding agent**

The proposal says: "Run the coding agent on Claude Fable 5.1 at default effort. Claude Opus 5.5 is the fallback, and Claude Sonnet 5.5 is the budget option because its tokens cost half as much as Opus 5.5's."

**On the starting model.** Most agent workloads should begin on the newest Claude Opus model at its default effort and be measured there. On Anthropic's SWE-bench Pro subset, which is not comparable to the public leaderboard, Opus 5.5 at its default `medium` solved 92.8% of tasks at $0.22 each. Fable 5.1 at its default `high` solved 92.3% at $1.19 each. That is the same score within noise for roughly five times the money, on a subset that both models largely saturate.

**On staying with Fable 5.1.** If a Fable model is needed, test Claude Fable 5.2 at `low`. Counted over 463 problems of that subset, it solved 94.6% at $0.39 per solved task, while Fable 5.1 at its default managed 92.4% at $1.17. The newer model at low effort did more for about a third of the cost.

**On the budget option.** The price claim is right: each Opus 5.5 token price, including cache reads, is twice the Sonnet 5.5 price. It doesn't follow that Sonnet 5.5 halves the bill, because a stronger model can finish with less work. On the same subset, Opus 5.5 at `low` matched Sonnet 5.5 at its default `high` (87.4% against 87.6%) and cost $0.12 against $0.11 per solved task, about 7% more. Please add Opus 5.5 at `low` to the test plan and report results from our own traffic.